**Selecting a Draining bucket after its IAM roles are removed**

A **Draining** bucket, meaning a customer-owned Amazon S3 bucket that a workspace once used and none uses now, shouldn't be selected for an Enterprise Frontier Safeguards (EFS, beta) workspace after its IAM roles are gone. Wait until the roles are back. On Claude Platform on AWS, or if the roles have fixed names, Anthropic doesn't check a Draining bucket before the save. The save can succeed even though Anthropic can't write to the bucket.